# Questions about refused process calls in Claude Code mods

**Why can another mod interfere with my call?**
In the Claude Code mods API, file, process, network, and most other calls on `$` are also events. Calling `$.fs.read`, for instance, fires `fs.read`. Mods handle events in a chain, and a mod that sits earlier than yours can watch the call, change it, or refuse it.

**Which call can be refused after the command has begun?**
`$.process.spawn`, the method that streams the output of a long-running command. A refusal can arrive after the command has produced output, or even after it has exited.

**Does a refusal roll anything back?**
No. Nothing the command did is undone. If it wrote files before the refusal, those files stay written, so a rejected `spawn` doesn't prove that the command never ran.

**How do I tell how far the command got?**
The call rejects, and the error message ends with one of two strings followed by the refusing mod's reason:

* `$.process.spawn started, and a plugin withheld its result:` appears when the refusing mod hadn't read the output to the end. If the command is still running, Claude Code stops it.
* `$.process.spawn ran, and a plugin withheld its result:` appears when the refusing mod had read the output to the end, which means the command had exited.

**What if the mod needs to send input to the process?**
Use `$.process.open`, available from Claude Code v2.1.336. It starts a process that the mod can both write to and read from:

```javascript
const { token } = await $.process.open({ argv: ['cat'] })
const output = await $.process.read({ token })
```

The same `token` goes to `send`, `signal`, `end`, and `close`.